The `q` query parameter of a Claude Code deep link (`claude-cli://open`) holds the text that pre-fills the prompt box. Its value must be URL-encoded, and `%0A` represents a line break in a multi-line prompt. The maximum is 5,000 characters. This link fills in two lines:

```text
claude-cli://open?q=Investigate%20the%20failed%20deploy.%0ACheck%20recent%20commits.
```

The text is not sent until the user presses Enter.